Logs or spans: a Rust application can observe its Claude API calls either way with the beta Anthropic Rust SDK. For spans, the application registers an OpenTelemetry tracer provider and receives one span per request, provided the right Cargo feature is on:

```bash
cargo add anthropic --features opentelemetry-0_33
```

For logs that show every request and response, two things are needed together: a subscriber, for example `tracing_subscriber::fmt::init()`, and the setting `RUST_LOG=anthropic=debug` when the program runs. These logs travel through the `tracing` crate.